**I keep my whole week in Todoist and I'm forever trying to block out time for things. What would Claude actually do for me if I added the Todoist plugin?**

According to its Claude marketplace listing, the Todoist plugin lets Claude assist you in "managing your productivity and time blocking." The listing names three ways Claude does this: it can search your current tasks, complete them, and handle general management of tasks in Todoist. Time blocking, the use you describe, is therefore one of the two purposes that the listing states, alongside productivity. The plugin's short description covers the same three actions: "Search, complete, and manage your tasks in Todoist."